**How many identities does the server need for its secret manager?**

One. A self-hosted Claude Managed Agents server should reach its secret manager through a single identity, limited to the name prefix under which the server writes secrets. On Azure, the limit is a dedicated key vault, since roles there don't stop at a prefix. That identity can read everything under the prefix. You don't have to draft the permissions from scratch: the archive includes `hashicorp-vault-policy.hcl`, `azure-key-vault-role.json`, `gcp-secret-manager-role.yaml` and `aws-secrets-manager-policy.json`, all in the `iam/` directory.